**Q: We already manage access with IAM and log with CloudTrail. My understanding is that those still apply to agents built with Claude Managed Agents for Amazon Bedrock. Correct?**

Yes. Teams that use Claude Managed Agents for Amazon Bedrock build under the AWS governance controls they already use. Anthropic names two of those controls specifically: IAM to manage agent access, and CloudTrail to log activity.

Claude Managed Agents for Amazon Bedrock is the service, operated by AWS, for building and running agents that can work for hours at a time. Anthropic announced it at AWS re:Invent, and it was in public preview at that point.